Cloud environment, connectors, plugins, instructions and model are the settings a user can configure. At the start, the user also chooses a goal along with the repo or context, and Claude opens with suggestions for work it is able to take on immediately. That is how setup goes in the redesigned Claude projects that Anthropic released as a Claude Code beta on September 17, 2026.